Workload Identity Federation (WIF) on the Claude Platform does not require an all-at-once switch away from API keys. Because API keys work alongside WIF, an organization can migrate a single workload at a time. Anthropic provides setup guides for each identity provider, and a first workload can also be connected by opening the Claude Console.